A veteran pricing analyst can glance at a rival's offer and know how to respond, but none of that know-how is written down, and her manager wants an automated system to benefit from it. Accenture built a "Skill Studio" for Cox Communications to capture this kind of judgment, which used to live only in people's heads. As Anthropic's case study of June 29, 2026 describes it, business users document tacit knowledge there as reusable skills that Cox's pilot go-to-market agent calls on when it needs them. One skill covers how to interpret competitive data and formulate actions from it. Most skills are optional: the agent may use them but is not required to. It can also modify skills over time as it optimizes its actions and learns from results.